Months and stages have a natural order and keep it; other categories on a chart are sorted by value instead of alphabetically. Gridlines, borders and backgrounds that convey no information count as chart junk and get removed, and each visualization is given room rather than being packed against its neighbors. Such is the layout advice of the data-visualization skill, which belongs to the Data Analyst plugin in Anthropic's anthropics/knowledge-work-plugins repository.